Before contacting Anthropic support about a failing call, the maintainer of a Go parking-permit chatbot starts writing HTTP middleware just to capture the status code, the error body and some identifier for the request.

The Anthropic Go SDK already gathers those details. Whenever the Claude API answers with a non-success status code, the SDK returns an error of type `*anthropic.Error`. It contains the `StatusCode`, the `*http.Request`, the `*http.Response` and the JSON of the error body, much like other response objects in the SDK. It also holds the `RequestID` taken from the response headers, which is useful when troubleshooting with Anthropic support.

```go
var apierr *anthropic.Error
if errors.As(err, &apierr) {
	fmt.Println(apierr.StatusCode, apierr.RequestID)
}
```

Errors that didn't come from the API, such as a failed connection, have other types.